**Q: I'm running a small workshop on calling Claude from TypeScript. What should attendees type to get from nothing to a running file, and does the import use curly braces?**

Have them prepare a folder, mark the project as a module, and install the Anthropic TypeScript SDK, whose npm package is `@anthropic-ai/sdk`. These are the commands from the Claude API quickstart:

```bash
mkdir claude-quickstart && cd claude-quickstart
npm init -y
npm pkg set type=module
npm install @anthropic-ai/sdk
```

The import has no curly braces. At the top of `quickstart.ts`, the client class comes in like this:

```typescript
import Anthropic from "@anthropic-ai/sdk";

const client = new Anthropic();
```

After they add a request, `npx tsx quickstart.ts` executes the file. Each attendee also needs credentials beforehand, either from `ant auth login` or an API key exported as `ANTHROPIC_API_KEY`.